**My marketing lead assumes an AI chatbot will sound generic and that only trained humans can stay on brand. Is she right?**

Anthropic's customer support guidance for Claude Platform points the other way: wanting a consistent brand voice is listed as a reason to use Claude. You can instruct Claude to represent your brand's tone and values consistently across conversations. Human agents, by comparison, might differ from one another in how they communicate. The mechanism is instruction, so the work on your side is telling Claude what tone and values the brand stands for. If uneven style between agents is something your team already worries about, count it among the indicators for automating a portion of support.